To let Claude work on pull requests opened by `renovate[bot]` in a github.com repository, drop the `[bot]` suffix, add the prefix `bot:`, and write the result as `"bot:renovate"`. That string belongs in front matter on the default branch:

```yaml
steward:
  bot_authors: ["bot:renovate"]
```

The file is `.claude/skills/steward/SKILL.md`, which you create when it's missing, with nothing above the front matter, since that must start on line one. A file with existing front matter needs just these lines added. PR Steward, which attempts fixes on pull requests, takes its bot list from this `steward:` block.